**What a callback handler reads when approval doesn't succeed**

A developer writing the callback route for Claude Platform OAuth, a Beta Service whose behavior can change, needs to know where failure details appear. They come in the query string of the redirect URI, the address to which `auth.claude.com` returns the browser. Code that already handles RFC 6749 (OAuth 2.0) errors covers the standard ones, but it needs one extra case for the nonstandard `user_profile_already_linked`. The four parameters to read are `error`, `error_description`, `state`, and `iss`.